An on-call engineer has only a shell open and needs the secret for a tunnel right away, without writing a program.

A single curl command against the Claude API's Tunnels API does it. He sets `TUNNEL_ID` to the tunnel's `tnl_...` ID and `ANTHROPIC_API_KEY` to his key, then sends an empty POST to the Reveal Tunnel Token endpoint:

```bash
curl https://api.anthropic.com/v1/tunnels/$TUNNEL_ID/reveal_token \
    -X POST \
    -H 'Content-Length: 0' \
    -H 'anthropic-version: 2026-10-21' \
    -H 'anthropic-beta: mcp-tunnels-2026-06-22' \
    -H "Authorization: Bearer $ANTHROPIC_API_KEY"
```

The `tunnel_token` field of the JSON response is the connector token used to run the tunnel, and he treats it as a credential. The `anthropic-beta` header is required because the Tunnels API is in research preview, and the API may change without a deprecation period.